Retry, regenerate, rewind, restored checkpoint, branch, and editing and resubmitting the latest turn are all non-edits for the Claude API's preserved-thinking check. That check, active on Claude Haiku 5.5, Claude Fable 5.1 and other listed models, compares the prefix before each `thinking` block, and none of these operations changes it, so no fix is needed (Tier 0). Two causes sit at the opposite end. An unrecorded strip-and-retry and a missing predecessor are Tier 4, with no workaround.